**Is turning off our key the same as wiping the data?**

*Q: A teammate calls our customer-managed key a "self-destruct button" for our Claude Platform data: disable it and everything is erased, past access included. Is that a fair description?*

No, it overstates the effect. A customer-managed key (CMEK) is a key that you hold in your own key management service and that Anthropic uses to encrypt your data. Within about an hour of your disabling it, Anthropic can no longer decrypt the data it protects.

Three limits apply. Revoking or disabling the key deletes nothing. Reads that happened before that point stay as they happened and aren't undone. And a small set of records sits outside the key entirely, so cutting off the key doesn't cover those records.